**MCP server won't connect in Claude Code. First thing to check?**

Its status. Claude Code reports the state of each MCP (Model Context Protocol) server in two places. Inside a session, open the panel:

```text
/mcp
```

From your shell, outside a session, run:

```bash
claude mcp list
```

What you see points to the type of problem, for example `! Needs authentication` for a server awaiting sign-in, `✘ Failed to connect` for one that didn't start or respond, or `No MCP servers` in `/mcp` when none were found. The `/mcp` panel also lets you act on the result: you can reconnect a server or authenticate to it without leaving the session.